**When several agents are working in a Claude Code session, how does my hook know which one triggered it?**

Two fields in the hook's JSON input answer that: `agent_id` and `agent_type`. Together they tell your script which agent the hook fired in, such as a subagent, an in-process teammate, or the agent you chose with `--agent`.

`agent_id` is the unique identifier of the subagent or in-process teammate the hook fires in. `agent_type` is the agent's name, for example `"Explore"` or `"security-reviewer"`, and it is present when the session uses `--agent` or the hook fires inside a subagent. Use the name when your script should behave differently for a kind of agent, and the ID when you need to identify a specific one.